Crunchbase MCP, the Claude marketplace listing that brings Crunchbase's private market data and predictive signals into AI tools and agents, names its intended audience directly. Crunchbase says the product is built for investors, go-to-market teams and product builders. It then extends that audience to "anyone else who needs answers, not just search results," so the three named groups are not presented as the only users.